Nobody at the animation studio wants to block anything. The developer building its internal usage wallboard only wants Claude conversations to arrive as they happen, so that the charts stop lagging behind a scheduled fetch.

Inference hooks fit, even though they're designed around verdicts. In a Claude Enterprise organization, Anthropic posts each governed transcript to the organization's AI security server before inference. A server that archives the transcript on arrival and always returns this verdict lets every request proceed:

```json
{"action": "allow"}
```

The result is real-time transcript archival, a push-based alternative to polling the Compliance API, which retrieves activity and chats after the fact. The same stream supplies prompt telemetry, measuring how the studio uses Claude at the moment of use. The server still has to answer within the verdict timeout, which is 5 seconds by default.